Suppose a team wants Claude to search and fetch pages only from a handful of trusted sites, and it must decide which API to build on. Either the Messages API or Managed Agents can do this for the `web_search` and `web_fetch` tools, but their release status is not the same: the Managed Agents version is still in Beta, while the Messages API version is marked Available. On Claude Platform, the capability is called web domain restrictions, and both APIs configure it with `allowed_domains` or `blocked_domains`.